**From frontier model down to the lowest-cost tier**

The most capable model can be too expensive at scale, so it helps to know the ranking. Among the newest models in Anthropic's cost measurements, the frontier position, highest in both cost and capability, belongs to Claude Fable 5.2. Claude Opus 5.5 follows, then Claude Sonnet 5.5. Lowest on both counts is Claude Haiku 5.5. A team running many requests whose results it is able to check should start its trials with that last model.